Claude Cowork gives Claude access to local files so that it can complete tasks autonomously. Justin Spratt of Quantium, an AI and data analytics company headquartered in Australia, described enterprise interest in it during a Claude Enterprise Q&A with Anthropic. "The demand for Cowork is enormous," he said. "Every CIO and CISO we talk to is asking about it."